To find the name of a file Claude worked with, the text it read, or an artifact it generated, look at the tool calls in a session transcript from Anthropic's Compliance API: artifacts sit in the inputs, and file names and text contents show up through inputs and outputs. Skills differ by session type. A remote transcript includes skill content. A local transcript includes it if the client sent it as message content, where it looks like any other user text.